Sam's script measures how long employees wait for an answer after asking for a connector. It crashes on some rows because the decision date is empty.

Those rows are undecided requests. In the entries returned by List Connector Request Requesters, part of the beta Connectors API for Claude Enterprise organizations without HIPAA readiness enabled, `status` stays `pending` until a decision is made and then becomes `approved` or `denied`. The `resolved_at` field, an RFC 3339 datetime string for the moment of decision, is null while the request is `pending`.

Sam should check `status` first and compare `resolved_at` with `created_at` only for approved or denied entries. The script must also tolerate a null `resolution_id`. That field, prefixed `rsln_`, identifies the decision that answered the request, matches a Connector Request's `resolution_id`, and is null in the same cases. Calls need the header `anthropic-beta: ce-connectors-2026-09-16`.